**What an Optibot Code Review returns**

*Q: Optibot review in Claude Code: what comes back?*

Each review from the Optibot Code Review plugin produces a summary of the changes and file-level inline comments, and it tracks your daily usage quota, the allowance of use you have per day. According to the plugin's listing in the Claude marketplace, the feedback is line-specific: it comes with file paths that show where an issue sits, and with actionable fix suggestions. So, by the listing's account, a review gives both an overview of what changed and comments tied to particular files and lines, with quota tracking alongside.